**You're asked to put a colleague's Slack channel under Terraform**

You may not know whether anyone configured Claude there before. It matters, because applying a new resource to a channel that is already set up in Claude Tag clears the stored settings you didn't write, and they can't be restored. Find out by looking the channel up with the Claude Tag API (beta, Claude Enterprise organizations only). A match calls for an import or for writing out every setting to keep. No match means you can go ahead and add an `anthropic_beta_claude_tag_slack_channel` resource.